When a non-lawyer answers that no attorney has reviewed a gap closure or compliance certification, they get a brief to bring to one. It sets out the gap (requirement, source, and the finding of the policy diff, the comparison of regulation against policy), the reach and limits of the proposed resolution, and any remaining gap or ambiguity. Open questions, possible ways things could go wrong, and questions for the attorney complete it. This brief is defined in gap-surfacer, a skill of the regulatory-legal plugin in Anthropic's claude-for-legal GitHub repository.